**If a Claude Code skill sets its own `model`, do the subagents and compaction switch to that model too?**

Not since version 2.1.330. When Claude runs a skill that has a `model` setting, subagents, forks, compaction and `/recap` stay on the session's model. The exception is skills marked `context: fork`, which this change does not cover.

A related update in the same release concerns prompt hooks, whose `model` field now accepts model aliases. You can write a short name such as `haiku` or `sonnet` there. The two changes are separate: one limits how far a skill's model setting reaches, and the other widens what a prompt hook's `model` field will take.